Fifty cents above the base input price, double the base input price, and one tenth of it: these are the three positions that cached tokens can take on a Claude Sonnet 5 bill, where ordinary input is $2 per million tokens. The first, $2.50, is a write to the 5-minute prompt cache. The second, $4, is a write to the 1-hour prompt cache. The third, $0.20, is a cache read on this model.